The Claude Console and the API are the two ways to create a customer's user profile and mark it as eligible for Enterprise Frontier Safeguards (EFS). In the Console, an Organization Admin does the work. One kind of customer narrows the choice: for a customer who buys API access from the platform, the user profile is created with the API, because the Console can't set `access_type` (`accessType` in Java and PHP, `AccessType` in C# and Go).